Edited code or prompts reach the running agent through a new Docker image and a runtime update, with a wait of roughly 15-20 seconds for `"status": "READY"`. The sequence looks up the ECR image URI, logs in, builds, pushes, updates the runtime's image and env vars, and polls its status:

```bash
make show-config  # get ECR_URI
aws ecr get-login-password --region us-east-1 | docker login --username AWS --password-stdin <ECR_URI>
docker build --platform linux/arm64 -t <ECR_URI>:latest .
docker push <ECR_URI>:latest
make update-runtime-env
make get-runtime  # check "status": "READY"
```

These are steps 2 to 4 of the test quick start in CLAUDE.md of Anthropic's archived riv2025-long-horizon-coding-agent-demo.